**Troubleshooting: a RAG system answers from the wrong part of a document**

**Symptom.** A RAG (Retrieval Augmented Generation) application holds a report with one section on medical research and another on software engineering. Someone asks, "How many bugs did engineers fix this year?" and the prompt receives medical research text. The medical section calls something a "bug" in a different sense, and that word alone was enough for its chunk to be retrieved.

**Where to look.** The Claude Academy course "Claude with Amazon Bedrock" uses this case to illustrate poor chunking, so begin by reading the chunks, the pieces into which the document was divided.

**If the chunks are size-based.** Dividing by roughly equal character or word count is the most straightforward method, simple to build and reliable on all kinds of documents. It has three known downsides to check for:

- words cut off mid-sentence,
- chunks stripped of the context that surrounded them,
- related material scattered over more than one chunk.

**Possible fix.** When the report has consistent formatting, such as markdown with clear headers, try structure-based chunking. It splits on those structural elements, so each chunk lines up with the way the document is organized, and medical research and software engineering each get their own chunk.

**When that fix doesn't apply.** Structure-based chunking depends on guarantees about document structure. Plain text files and inconsistently formatted documents won't split reliably this way.

**Confirming the result.** The right strategy depends on the use case and often takes several rounds. Rerun your own documents and questions after each change, and refine according to the quality of what comes back.